A solo developer's pub quiz app looks up background facts by meaning while a round is live, and Claude phrases the hints. Lookups must be quick and the budget is thin. The subject matter is general knowledge, so no specialist model is needed.

Anthropic does not offer an embedding model, that is, a model that turns text into vectors for similarity search. Voyage AI by MongoDB is one provider, and it is worth assessing others too. Its three recommended general-purpose models differ in what they favour: `voyage-4-lite` has the lowest latency and cost, `voyage-4-large` gives the best quality, and `voyage-4` balances the two.

`voyage-4-lite` suits the live quiz. If finding exactly the right fact later outweighs speed and price, `voyage-4-large` is the alternative. Whichever is chosen, retrieval calls should set `input_type` to `"query"` or `"document"`.